When a business has two accounting ledgers connected, a cash flow forecast should draw its totals from just one of them, and the user decides which by naming the source of record. No ledger ranks above another: MYOB, NetSuite, QuickBooks, Xero and Zoho Books count as peers. Anthropic's Small Business plugin sets this instruction for Claude in its cash-flow-snapshot skill.